Claude API errors containing `The block is bound to a different conversation` have more than one cause, and one involves async tool calls. If such a call was still running during compaction at a token threshold, and you edited or removed it afterward, the error can follow. Keep both the call and its latest result untouched in `messages`, which the C# and Go SDKs spell `Messages`. Any result that arrives later goes in a new block.